**Prompt cache lifetime**

The prompt cache is where Claude on Amazon Bedrock keeps its processing work so that follow-up requests can reuse it. Claude Academy's Claude with Amazon Bedrock course gives its lifetime as only 5 minutes. Because of that short life, prompt caching is most useful when an application sends the same content repeatedly within a short timeframe, so that follow-up requests arrive while the stored work still exists.